Where a session runs decides whether skills committed to GitHub can reach the agent. Claude Managed Agents (beta) finds such skills by scanning `.claude/skills` in a repository mounted with a `github_repository` resource, and that kind of resource is unsupported on a self-hosted sandbox. If your plan is to keep `SKILL.md` files in a repository and have them discovered when the session starts, the session belongs in a cloud sandbox.